**Planning review: checking a rollout plan for Enterprise Frontier Safeguards**

A reviewer of a plan to offer Enterprise Frontier Safeguards (EFS) to customers can check it against three sets of conditions. EFS lets eligible customers use supported Claude models while the serving company or the customer holds the bucket for safety data.

**Model.** Every model named in the plan should be on the supported list. From version 5 onward, that list has `claude-fable-5`, `claude-fable-5-1`, `claude-fable-5-2`, `claude-opus-5`, `claude-opus-5-5`, `claude-opus-5-6`, `claude-sonnet-5`, `claude-sonnet-5-5`, `claude-sonnet-5-6` and `claude-haiku-5-5`. The supported 4.x models are `claude-opus-4-8`, `claude-opus-4-7`, `claude-opus-4-6`, `claude-opus-4-5-20251101`, `claude-sonnet-4-6` and `claude-haiku-4-5-20251001`.

**Platform.** Five platforms carry the capability, and it is in beta on all of them: the Claude API, Claude Platform on AWS, Amazon Bedrock (bedrock-runtime), and both the Anthropic managed and Google managed forms of Claude Models on Google Cloud. A plan should not describe any of them as past beta.

**Existing agreements.** Find out whether the company has a Business Associate Agreement (BAA) with Anthropic. If so, Amazon Bedrock and Claude Models on Google Cloud (Google managed) drop out, since EFS is not currently available there with a BAA. If the company has Legacy Zero Data Retention (ZDR) in addition to the BAA, the plan should place EFS in a new organization. Strike any step that confirms the current organization is free of protected health information (PHI), whether in the Verification Portal or through the account team.